**Q: I've used Claude Code for a while, and my understanding is that switching models mid-session breaks the prompt cache, and that changing effort or fast mode does too. Is that correct?**

That is correct, according to Anthropic's webinar "Maximizing Value from Claude Code." It identifies three changes that break the prompt cache in Claude Code: the model, the effort level and fast mode. The cache matters because it is what keeps a session's history costing less than the regular input price. The webinar does not tell you to avoid these changes altogether. Its point is about timing: it teaches the right moments to make them, so that the session's history stays cached and you get the most out of prompt caching.